Five frontmatter fields describe a rule when only one pattern needs watching. To block rm -rf in Bash commands, the file gives a `name`, sets `enabled`, picks the `event`, states the `pattern` and chooses the `action`:

```markdown
---
name: block-dangerous-rm
enabled: true
event: bash
pattern: rm\s+-rf
action: block
---
```

Markdown text placed below the closing `---` becomes the message that is displayed on a match. The README of hookify, Anthropic's plugin for creating custom hooks, calls this shape a simple rule with a single pattern.